Late in the month, one newsroom using a headline-testing product finds that its Claude features have stopped, while every other newsroom works normally. The logs show `linked_organization_spend_limit_reached`.

The product uses Linked billing (Claude Platform OAuth, beta), in which each customer's Claude organization pays for its requests. The Claude API refuses customer-billed requests with this code in three situations:

- The customer's spend through your app has hit their cap.
- The customer's organization has reached its own monthly spend limit.
- No credit on the customer's account can pay.

All three concern the newsroom's side, and the Claude API never bills you instead. On `/v1/messages`, detect the code in `error.details.error_code` and show the newsroom a message naming the three possibilities, since one code covers them all.